# How to fill in charts in the S&P Global earnings preview report

These steps follow report-template.md from the earnings-preview-beta skill in S&P Global's plugin (anthropics/financial-services repository). The report draws its charts with the Chart.js library.

**1. Keep the plugin registration.** The template loads chartjs-plugin-annotation from a CDN. It becomes a global once its script tag loads, and it must be registered explicitly:

```js
if (window['chartjs-plugin-annotation']) {
  Chart.register(window['chartjs-plugin-annotation']);
}
```

**2. Use only the supplied helpers.** There are six: `createRevEpsChart`, `createMarginChart`, `createRevGrowthChart`, `createAnnotatedPriceChart`, `createCompPerfChart` and `createPEChart`. The template's comments forbid rewriting them and forbid custom inline Chart.js code.

**3. Give every chart a separate script tag with try/catch.** The stated purpose is that a syntax error in one chart must not break the others. The catch block reports the failure through `console.error`.

**4. Pass the right quarters.** `createRevEpsChart` makes a combo chart, with revenue as bars against the left y-axis and diluted earnings per share (EPS) as a line against a right-hand axis named `y1`. Its sample call covers eight quarters. `createRevGrowthChart` receives only the quarters for which year-over-year (y/y) growth can be computed, the most recent 4. It paints zero or positive growth green and negative growth red.

The template's sample call for Figure 3 shows steps 2 to 4 together:

```html
<script>
try {
  createRevGrowthChart('chart-rev-growth',
    ['Q1 FY25','Q2 FY25','Q3 FY25','Q4 FY25'],
    [6.0, 4.8, 3.1, 2.7]
  );
} catch(e) { console.error('Figure 3 error:', e); }
</script>
```